**Capping what a Managed Agents session spends on Amazon Bedrock**

A Claude Managed Agents session on Amazon Bedrock (beta) has no spend ceiling unless the request that creates it asks for one. An enforced cap needs a list price for each model that might run, meaning the agent's model plus the model of every agent listed in its `multiagent` roster. If any of them lacks a list price, a request for the cap is rejected with a 400 error. The ceiling is set through the optional `budget` body parameter of `POST /anthropic/v1/sessions`.